**How do I pick someone to share the Claude Code champion role? Go for the most senior engineer?**

Seniority is not the signal that the Claude Code champion kit points to. Look at who asks you the most questions about Claude Code: that colleague is usually ready to become the next champion, the teammate who shares discoveries and helps others adopt the tool. The handoff has two steps. Forward them the champion kit, then split the responsibilities for the team's Claude Code channel between the two of you. The kit rates the effort involved as negligible.